An empty contribution view right after setup is expected on the Claude Code analytics dashboard for Team and Enterprise plans, since the first data usually takes up to 24 hours and refreshes come once a day. Sometimes the wait is longer and calls for returning in a few days; the dashboard signals that with the message "Data processing in progress". When nothing arrives after that wait, the next check belongs to a GitHub admin: whether the Claude GitHub app is installed. Contribution metrics are in public beta.